**How Claude Code knows which language server to start**

To use a language server, Claude Code needs to know which command launches it and which file extensions belong to it. That information comes from a code intelligence plugin. One plugin makes the connection to one language server, and the two sides communicate through LSP, the Language Server Protocol. A project written in both Python and Rust would therefore use `pyright-lsp` for its Python files and `rust-analyzer-lsp` for its Rust files.